A provisioning script at a ferry-timetable company finished cleanly: the safeguards setting is on for the workspace behind its delay-announcement writer, and nobody opened a browser. Now the team needs an ID for its requests, and the app has never had one approved.

The script turned on Enterprise Frontier Safeguards (EFS) with the Admin API, and that leaves two tasks on Claude Platform. First, create an `application` user profile. Second, request EFS approval for it from the Anthropic account team, or from the Anthropic sales team if the company has no account team.

These are the same steps that apply when the Claude Console didn't ask about end users. They belong to the path where one profile covers the whole application, which fits a platform whose answer about end users is No and that holds the key and bucket. An application with an already approved profile keeps using it.